Drafting a follow-up, recapping decisions, or getting a user ready for their next call are tasks Claude can perform from complete meeting summaries and transcripts. Claude can fetch both through the connector for TwinMind, the AI meeting memory app in the Claude marketplace, whose listing describes this ability as pulling full meeting context.